Priya runs platform engineering at a logistics company. Her developers install add-ons that rewrite what Claude Code does before a tool runs, and she wants her team's own check to get the first look and the last look at each step.

Those add-ons are mods, plugins that run code inside Claude Code, and each event passes through them in turn. Priya should list her organization's mod id in `prependPlugins` in managed settings. A prepended mod sees an event before any user's mod and sees the event's result after them, so it can change the event, refuse it, or skip the users' mods. She should also name `sec-default@builtin` in that list to keep the built-in guard.

On Claude Code v2.1.323 or later, she needs to check that her hooks still reach other mods' controls and drawings. A `ui.focus` hook, for example, needs a wider matcher to receive other mods' `$.ui.focus` calls.